On a Free, Pro, Max, or Ultra plan, Claude requests confirmation by default before it sends a Teams chat message or posts or replies in a channel through the Microsoft 365 connector, so long as "Automatically approve" mode isn't in use. Users who would rather skip that prompt can treat these tools like any other tool and select Always allow for them.